`server/discover` capabilities are where an MCP server advertises the Beta MCP Events extension. The server adds the identifier `io.modelcontextprotocol/events` under `extensions` in its result:

```jsonc
{
  "result": {
    // Other fields...
    "capabilities": {
      "extensions": {
        "io.modelcontextprotocol/events": {
          "listChanged": true,
        },
      },
    },
  },
}
```

The `listChanged` setting is conditional. A server sets it if it sends the notification `notifications/events/list_changed`.